**`index` and `final` in Claude Code MessageDisplay input**

`index` and `final` are the two position fields in the input of a Claude Code MessageDisplay hook, which is called with batches of newly completed lines as an assistant message streams. `index` counts batches within the message starting from zero. `final` is `true` on the last batch, and each message has exactly one such batch. Because batch boundaries depend on how the text streams, a hook should rely on these two fields rather than assume a particular grouping of lines.